**User-defined tool results as untrusted strings in programmatic tool calling**

User-defined tools that Claude invokes through programmatic tool calling hand their results back as strings. On the Claude API this feature runs Claude's code in a code execution container (tool version `code_execution_20260120` or later). A result string can hold any content, including code snippets or executable commands that the execution environment might process. Developers should validate results from tools that return data from external sources or accept user input, since code injection becomes a risk if the output is interpreted or run as code.